**Q: PulseAudio is installed and `zoomus.conf` exists. I think the remaining step for a headless Zoom bot is to start the daemon and load null sinks as fake devices. Sound right?**

Yes, that matches what the Zoom plugin's `meeting-sdk/linux` skill does for headless Zoom Meeting SDK Linux bots. It starts PulseAudio and then creates two virtual audio devices:

```bash
pulseaudio --start --exit-idle-time=-1
pactl load-module module-null-sink sink_name=virtual_speaker
pactl load-module module-null-sink sink_name=virtual_mic
```

The start command carries the flag `--exit-idle-time=-1`. Both devices come from `module-null-sink`, loaded through `pactl`; one is named `virtual_speaker` and the other `virtual_mic`. These commands complete the skill's solution for raw audio in Docker, where PulseAudio and the `~/.config/zoomus.conf` file are required even without a GUI.